**Non-interactive mode (Claude Code)**

Non-interactive mode, formerly called headless mode, makes Claude Code execute a single prompt and exit without opening an interactive prompt. You invoke it with `-p` or `--print`, and it is used for CI, scripts, and piping. The run is still saved as a resumable session unless you pass `--no-session-persistence`. The Agent SDK is the Python and TypeScript equivalent.

```bash
claude -p "Summarize this repository"
```